**`syncClaudeAiSkills` and `syncClaudeAiPlugins` in Claude Code**

`syncClaudeAiSkills` and `syncClaudeAiPlugins` are the opt-out settings for account syncing, a feature added in Claude Code 2.1.275. With syncing, the skills and plugins enabled on a user's claude.ai account are synced to terminal sessions signed in with that account. A user opts out by setting the relevant option to false:

```
syncClaudeAiSkills: false
syncClaudeAiPlugins: false
```

In the same version, Write and Edit results for files in the synced account-skills folder began to say that the change is not saved to the account and how to save it.